Having inherited a library-catalog chatbot with Claude API calls scattered across dozens of files, a developer has been searching for model names by hand and listing suspicious parameters in a notebook. She wants a picture of the risk before anything changes for Claude Fable 5.2.

Claude can do that survey through the `/claude-api` command. This prompt asks for a list of what would break and tells Claude to leave the code untouched:

```text
/claude-api list what breaks moving to claude-fable-5-2. Don't edit code.
```

After reviewing the list, she can ask Claude to carry out the migration of the existing project:

```text
/claude-api migrate this project to claude-fable-5-2
```

The first prompt replaces her notebook with a check that changes nothing, and the second one moves the chatbot's code to `claude-fable-5-2`.